Creators who want their choices about AI to be informed and intentional can take a Claude Academy course built for that purpose. It teaches analytical tools for working out whether AI has a place in a creative practice and, if so, how it should be used. Deciding against AI counts as a valid result, as does integrating it. The course is called "AI Fluency for Creative Work."